Newly promoted to run a mobile app team, a former designer has inherited a calendar of recurring meetings and cannot say what each is for. The stakeholder-update skill in Anthropic's product-management plugin has a Meeting Facilitation part that covers four meeting types, giving each a purpose, a format and facilitation tips.

The stand-up, or daily sync, surfaces blockers, coordinates work and maintains momentum. Sprint or iteration planning commits the team to work for the next sprint and aligns it on priorities and scope. The retrospective reflects on what went well, what did not and what to change. The stakeholder review, or demo, shows progress, gathers feedback and builds alignment.

The plugin is designed primarily for Cowork and also works in Claude Code. It installs with:

```
claude plugin marketplace add anthropics/knowledge-work-plugins
claude plugin install product-management@knowledge-work-plugins
```